A program manager at a community arts nonprofit needs a plan for a membership drive, but the board won't approve spending until next month. He worries that he can't plan anything without a figure.

He can. In the campaign-plan skill of Anthropic's Marketing plugin, the budget range is an optional input, given as an approximate amount or a budget tier. If the user provides none, the skill tells Claude to generate a channel-agnostic plan and to note where budget allocation would matter.

He would still supply the goal, the audience, and the timeline, since the skill tells Claude to ask for those if they are missing. Some parts of the brief depend on having a budget: the Budget Allocation section, and the allocation suggestion for each recommended channel, appear only if one was provided. The notes show him which decisions turn on the board's number.